Links in a catering company's recipe tracker have started to come back empty. Each link stores only the ID of a Claude chat or uploaded file and fetches the content through the Compliance API when someone clicks.

Chat, file and project content lasts as long as the organization's claude.ai retention policy says, unless a user deletes it sooner. The organization sets that policy, and once retention has removed an item, the Compliance API can't return it. The stored ID then leads nowhere.

The developer should compare the policy with how long the content is needed. Where the policy is shorter, as when it ends before an organization's eDiscovery horizon, the integration has to export chat and file content before the retention window expires and keep it in its own storage. These content endpoints serve Claude Enterprise data only.